**Q: I don't write much code, but I deal with piles of contracts and specs. I assumed Anthropic pitched Claude Sonnet 4's million-token context only at programmers. Was that the case?**

A: That assumption is mistaken. In its August 12, 2025 announcement, Anthropic named document synthesis as a use case for Claude Sonnet 4's 1M token context, next to code analysis and agents. Document synthesis means processing extensive document sets, and Anthropic's examples were legal contracts, research papers and technical specifications. The company said developers could analyze relationships across hundreds of documents while maintaining full context. The capability was offered to developers through the Anthropic API, Amazon Bedrock and Google Cloud's Vertex AI.